**Cash and fiscal year for a Zoho Books report**

How much cash a Zoho Books business holds can be reported as balances only, because there is no feed of bank transactions. Claude reads `current_balance` for every active account from `list_bank_accounts`, where each account also shows an `uncategorized_transactions` count. To line periods up with the business's year end, it uses `fiscal_year_start_month` from `get_organization`, the record that also holds `currency_code` and `country_code`. This guidance is part of the report-builder skill in Anthropic's Small Business plugin.